**Q: First time onboarding a client who holds their own bucket under Enterprise Frontier Safeguards. Once the bucket is registered, what's the sequence to go live?**

There are four steps on Claude Platform, in this order:

1. Create a workspace linked to the customer through their user profile. The link is permanent.
2. Tell the customer what to expect, such as setting up their own alerts for Safety Cases and the fact that new objects can be slow to appear.
3. Send test requests with the customer's user profile ID through the linked workspace while the customer checks their bucket.
4. Send real traffic through that workspace, with the user profile ID on every request.

During the beta, talk to your Anthropic account team before you attach a customer's bucket or register their key.